**Planning a backfill of Compliance API local sessions in monthly windows**

Suppose a Claude Enterprise organization wants the metadata of roughly 60,000 local sessions (Claude conversations run on users' machines) created in July and August 2026. The source endpoint is `GET /v1/compliance/apps/sessions/local`.

*How can the work be divided?* The list cannot be split by user or by organization, since it has neither filter and returns metadata for all linked organizations the key can read. Its `created_at` filters are the way to cut it, and each takes an RFC 3339 timestamp with a mandatory UTC offset.

| Window | Lower bound | Upper bound |
| --- | --- | --- |
| July | `created_at.gte=2026-07-01T00:00:00Z` | `created_at.lt=2026-08-01T00:00:00Z` |
| August | `created_at.gte=2026-08-01T00:00:00Z` | `created_at.lt=2026-09-01T00:00:00Z` |

A window generator must keep every upper bound later than its lower bound. Otherwise the API answers 400 Bad Request. Identical values pass only when `created_at.gte` is paired with `created_at.lte`, so a zero-width window built from `gte` and `lt` fails.

*How many requests?* `limit` defaults to 100 and tops out at 500. At the default, 60,000 sessions take about 600 requests; at the maximum, about 120. Within a window, sessions arrive newest first by `created_at`, with ties in a fixed server-side order. Paging goes forward only: feed `next_page` into the `page` parameter until `next_page` comes back `null`. No `has_more` field exists.

*How long may a window take?* Each walk should finish within 24 hours of its first request. A cursor older than that still works, but it is re-evaluated against the current retention boundary, which can skip sessions whose oldest retained activity is close to aging out. Smaller windows keep each walk short.